**Q: On call, and a Managed Agents cron deployment seems flaky: some mornings there's a session, some mornings nothing. Quickest way to see why?**

Ask for the failures only. In Claude Managed Agents (beta), every trigger attempt leaves a deployment run record, and ListDeploymentRuns filters them with `has_error=true`:

```
GET /v1/deployment_runs?deployment_id=...&has_error=true
```

Fill in your deployment's `depl_` ID. The results are paginated, so don't treat the first page as the full list. Each failed record has an `error.type` in place of a `session_id`. Examples include `session_rate_limited_error`, `agent_archived_error`, `environment_archived_error` and `vault_not_found_error`. Those four are examples and not a closed set, so any code that branches on the value should handle others. The SDK method is `client.beta.deployment_runs.list` in Python and `client.beta.deploymentRuns.list` in TypeScript.